**Claude apps gateway and `anthropic-beta` forwarding**

Claude apps gateway is Anthropic's own gateway for Claude Code, hosted by the organization that uses it, and it is tested alongside each Claude Code release. When Claude Code sends `anthropic-beta` values and request fields, the gateway forwards them to the model provider. Operators do not need to maintain a separate allowlist of those values and fields for them to pass through.